When a Zoom SDK app crashes on iOS, two things help: crash reporting switched on and a known path to the logs. The "SDK Logs & Troubleshooting" reference in the Zoom plugin (Anthropic's knowledge-work-plugins repository) finds the log location in Swift like this:

```swift
let logPath = MobileRTC.shared().getLogPath()
print("Logs at: \(logPath)")
```

Crash reporting is turned on through the same shared `MobileRTC` object:

```swift
MobileRTC.shared().setEnableCrashReport(true)
```